To let Claude Sonnet 5 ask Claude Opus 5.6 for strategic guidance during a Messages API request, add one tool entry with three mandatory fields: the fixed type string `advisor_20260301`, the fixed name `advisor`, and the ID of the model being consulted. That entry is the advisor tool, which is in beta. In the Python SDK:

```python
client = anthropic.Anthropic()

response = client.beta.messages.create(
    model="claude-sonnet-5",
    max_tokens=16000,
    betas=["advisor-tool-2026-03-01"],
    tools=[
        {
            "type": "advisor_20260301",
            "name": "advisor",
            "model": "claude-opus-5-6",
        }
    ],
    messages=[{"role": "user", "content": "Build a worker pool in Go."}],
)
```